**`betaZodTool()` or `betaTool()`? Autocomplete offers me both and I can't tell which to pick.**

Pick `betaZodTool()` unless you have a reason to avoid Zod. Both helpers in the Anthropic TypeScript SDK define type-safe tools for the tool runner, the beta feature that runs tools automatically when Claude calls them.

- `betaZodTool()` describes the input with a Zod schema and adds Zod validation. It is the recommended approach, and it requires Zod 3.25.0 or higher.
- `betaTool()` describes the input with JSON Schema and works without Zod.

The difference that matters at runtime is validation. With `betaTool()`, the input generated by Claude is not validated at runtime, so you perform any needed checks inside the tool's `run` function.